**Q: Is Claude Tag limited to firefighting, or can I hand it ordinary tickets too?**

It handles ordinary work as well. Claude Tag, available in Slack as of August 21, 2026, makes Claude a member of a channel under its own identity, and Anthropic's AI-native SDLC playbook says incidents are not the only work it picks up. When tagged on a ticket over MCP or asked in the channel, Claude triages the request the same way.

The size of the job decides the route. A small, well-bounded fix arrives as a PR through the review gate. Anything larger is written up as `intent.md`, the structured document that starts Stage 1: Plan of the playbook's lifecycle. At that point, in the playbook's words, "the loop starts feeding itself."